# Reading the Plugin object

When a Claude Enterprise administrator uploads a Plugin through the Plugins API (`POST /v1/organizations/plugins`), a successful call answers HTTP 200 with a Plugin object marked `"type": "plugin"`. The API is not offered to Claude Platform (Claude Console) organizations or to organizations with HIPAA readiness enabled. The object's fields sort into a few groups.

*Identity and placement:* `id`, `name`, `type`, `marketplace_id` and `owner`. *Descriptive text of the served version:* `display_name`, `description` and `manifest_version`. *Versions:* `latest_version_id` (the newest), `served_version_id` (the one claude.ai gives members) and `served_version_pinned`. *Installation:* `organization_installation_preference` and `organization_installation_preference_inherited`. *History:* `created_at`, `created_by` and `updated_at`. *Contents and risk:* `components`, `content_scan` and `reach`.

An excerpt of an example response:

```json
{
  "id": "plugin_01JyHfbRkZvD1gW7oTqXc3Ne",
  "components": [
    {
      "description": "description",
      "name": "review-pr",
      "type": "skill"
    }
  ],
  "content_scan": {
    "assessment": "warn",
    "reason": "credential_exposure",
    "status": "completed"
  },
  "latest_version_id": "pluginver_01KaZmQpRsTuVwXyZ2b4c6d8",
  "marketplace_id": "marketplace_01HxQ3v9KpZ2mTn8RwLc4Ys7",
  "served_version_id": "pluginver_01K9wPcHd4Rm2Tx8Vq6Ln3Sb",
  "type": "plugin"
}
```

Here `components` is an array, and its one entry describes a skill called `review-pr` through three keys: `description`, `name` and `type`. The `content_scan` object also has three keys. Its `status` of `completed` says the scan ran to the end (the alternatives are `processing` and `errored`), and it produced the `assessment` `warn` for the `reason` `credential_exposure`.

The example's IDs show their kind in a prefix: `plugin_` for the Plugin, `pluginver_` for either version, `marketplace_` for the marketplace, and `user_` for the member in `created_by`, as in `user_01WxYzAbCdEfGhJkMnPqRsTu`.